Qodo, using Claude, detects complex security vulnerabilities and subtle behavioral issues that syntax analysis tools and traditional static analysis tools miss, according to Anthropic's customer story on the company. The story gives one example. After Qodo identified a critical security vulnerability, a Qodo customer noted: "This issue was very hard to catch for engineers after hours of investigating."